"Find and book restaurants instantly" is the one-line tagline on a Claude marketplace listing for a plugin that handles restaurant reservations. The plugin behind that tagline is Resy. Anyone who wants to add it can go to its page at claude.com/marketplace/plugins/resy, where an "Add to Claude" link is provided and opens in a new tab.